Two dropdowns, two buckets: that was the plan at a bike-sharing company tidying storage for its rider-support assistant. The save went through, which looked like confirmation.

A successful save doesn't prove much here. On Claude Platform, with Enterprise Frontier Safeguards (EFS, in beta) customer-owned storage, a bucket different from the Sealed Safety Data bucket might not receive Transcripts and Safety Cases even when the save succeeds. Once the bucket's role names show it can receive them (they start with `anthropic-efs-<RoleDigest>-`), the correct setup is:

1. Open the workspace's Data retention page in the Claude Console.
2. Pick one bucket under **Safety Case and Transcript storage**.
3. Pick that same bucket under **Sealed Safety Data storage**.

If **Safety Case and Transcript storage** doesn't appear while the **Enterprise Frontier Safeguards** card is selected, contact your Anthropic account team.